Bling MCP, a plugin in the Claude marketplace that connects a Bling ERP account to Claude, has tools for contacts, proposals, purchasing and company data. In the list below, contacts, proposals and purchase orders each have a `create` and a `get` tool, and company data has one `get` tool:

```
createContact
getContact
createProposal
getProposal
createPurchaseOrder
getPurchaseOrder
getCompanyBasicData
```